**"is not a trusted plugin directory, and this run cannot stop to ask you about it"**

This error from `claude plugin eval` (Claude Code v2.1.269 or later) occurs on the first run against a directory that Claude Code doesn't trust yet, when it has no way to ask: stdin or stdout isn't a terminal, or `--json` was passed. One fix is to run `claude plugin eval <dir>` once in a terminal and answer the prompt. The other is to pass `--trust-plugin`, which is appropriate only if you trust the plugin's code and its suite.

```bash
claude plugin eval <dir>
claude plugin eval <dir> --trust-plugin
```